# Code review: client-side pruning of tool results (Claude API, Python)

This helper implements a client-side rolling buffer, meaning that application code rewrites an agent's message history before a request is sent.

```python
import copy

def prune_tool_results(messages, summarize):
    pruned = copy.deepcopy(messages)
    for m in pruned:
        if m["role"] == "user" and isinstance(m["content"], list):
            for block in m["content"]:
                if block.get("type") == "tool_result":
                    block["content"] = summarize(block["content"])
    return pruned

def keep_extract(content):
    if len(content) < 2000:
        return content
    rows = content.count("\n")
    return f"[claims ledger: {rows:,} rows reviewed; full listing dropped after use]"
```

**Structure: approved.** The function works on a deep copy and looks only at user messages whose content is a list. Within those it finds `tool_result` blocks and overwrites each block's `content` with whatever the caller's `summarize` function returns.

**Choice of approach: approved.** Pruning on the client is justified when server-side context editing or compaction gives too little control. Context editing would swap the whole ledger for a generic placeholder. With `keep_extract`, the ledger becomes a one-line extract and results under 2,000 characters pass through unchanged.

**Timing: check the call site.** Call the helper at task boundaries, such as between claims. This pattern is called jagged compaction: bulky results pile up and are dropped in a single pass, so the message array is byte-identical from one prune to the next. Expect one cold cache miss per prune, after which cache reads resume.

**Thinking blocks: change needed for some models.** The helper leaves assistant messages alone. On Claude models that run a preserved thinking check, collapsing an earlier result edits history and invalidates each thinking block after it, and the following request can be rejected. For those models, drop the affected thinking blocks during the prune, or trim with server-side context editing or compaction.